The AgentControl skills of the LaunchDarkly plugin for Claude do more than create and update agent configs. They also add online evals that use custom LLM-as-a-judge evaluators, which the plugin's marketplace listing says lets users watch quality in production. One of the listing's example requests for this is "Add an online eval to my support-bot agent config."